The 4.2-point pass-rate loss that Anthropic measured for Claude Opus 5.5 with Claude Haiku 5.5 subagents and a delegation prompt, against Claude Opus 5.5 alone, is partly a product of scoring rules. On this Claude Managed Agents coding benchmark, the gap shrank to 1.7 points once safety-stopped and voided attempts were dropped for both sides, and it was 3.6 after that configuration's part of one run was repeated. Only subagent setups had attempts whose safety coverage could not be confirmed. These voided attempts numbered 72 of 2,010 with the prompt, 57 in a single run.